After learning output formats, transforms and request bodies in the Claude API's `ant` CLI, a developer's next need decides what to read. Keeping API resources under version control, following scripting patterns, or calling the tool from Claude Code all lead to the CLI scripting and automation documentation. Setting up API keys, running on a headless host, working across multiple workspaces, or using named profiles is a matter of credentials, and those topics belong to the CLI authentication options documentation.